**Worked Example: A Three-Day Trip Planned with the Civitatis Plugin**

Consider a traveler who has added the Civitatis plugin from the Claude marketplace and is preparing a three-day city visit. The plugin supplies seven tools: search-activities, list-activities, get-activity-detail, check-availability, check-availability-batch, suggest-itinerary and add-to-cart.

The traveler starts by browsing activities and finds two tours that look appealing. Tapping into the first one opens its full detail view, which contains real photos, a description, traveler ratings and the cancellation policy. After reading the same details for the second tour, the traveler decides to keep both.

Next comes the schedule. For multi-day trips the Civitatis plugin can generate a day-by-day itinerary automatically from the destination's top activities. It can also let the traveler customize the itinerary with specific tours already found. Because this traveler has two tours in mind, the customized version is the natural fit, and both tours go into the three-day plan.

Booking is the last stage. The traveler adds a session of the first tour to the cart, and the plugin returns a secure checkout link. That link is how the purchase gets finished: the booking itself is completed on civitatis.com. In this example the plugin carried the traveler through reviewing details, arranging the days and filling the cart, and the Civitatis website handled the completion of the booking.